**Resetting nested keys with `ant apply`**

`ant apply` (Anthropic CLI, Managed Agents files) needs the full desired value to change or reset a key inside a field, such as a toolset's `default_config` or its `permission_policy`. Write the value out even when it is the default; do not delete the key or write `{}`.

```yaml
tools:
  - type: agent_toolset_20260401
    default_config: {permission_policy: {type: auto}}
```

After a deletion, the command can report no change and keep the old value, and another update to that resource can reset the key to its default without the plan showing it. Removing a `metadata` key does take effect.